**Q: I've heard Netomi argue that chat touches only a sliver of a big brand's traffic. Do they have numbers to back that up?**

They do, from the airline industry. Justin Wexler, President of Netomi, said the company works with the two largest airlines in the world. For one of those two, Netomi handles about 6.4 million chat visits a year, while that airline sees more than 2.2 billion visits across its digital experiences. Wexler used the comparison to ask why frontier intelligence should be limited to a corner of the website when it could shape the whole experience.